A plugin's `latest_version_id`, in the Plugins API on Claude Platform, is the pointer you follow when an ownership check on a whole plugin needs release notes. Take the ID from the plugin, read the version it names, and compare that version's `release_notes` with what you uploaded. This step matters when you do not know your key's `api_key_id` or when several runs share the key, for example after a resent Create a plugin request returns `409 plugin_name_taken` and points to an existing plugin.